**I completed Google's enrollment and created our buckets. Is the project now opted in to EFS for the Cyber Verification Program?**

It isn't. On Google Cloud's Agent Platform, that is, Claude Models on Google Cloud (Google managed), neither Google's enrollment steps nor the bucket setup opts a project in to Enterprise Frontier Safeguards (EFS). EFS is the beta offering that keeps stored prompts and responses in your own cloud account. To use the Cyber Verification Program with it, work through the setup guide that your Anthropic account team provides, in this order:

1. Set up your buckets.
2. Opt the project in to EFS.

From your description, the second step remains. The program also has to be on for the project.